How a Claude request is sent affects the rules for resuming it after a pause. Code that reads stream events directly must leave a block out of `content` when `content_block_stop` has `incomplete` set to `true`, whereas the SDK's streaming helpers move that block to `incomplete_content` themselves. Work submitted as a batch is another case with special handling. For this reason Resumable Messages, the Claude API beta with the header `resumption-2026-10-08`, sets special rules for both the SDK and the Message Batches API, alongside those for tools and message threads.